A Dockerfile for a board-game rules helper is nearly finished, with two blanks remaining: the pip line and the environment variable for the workspace. The project reaches Claude through Claude Models on Google Cloud (Anthropic managed), and its code is Python.

For that offering, the Anthropic Python SDK provides the `AnthropicGoogleCloud` client, which is in beta. The pip extra is spelled with an underscore:

```bash
pip install "anthropic[google_cloud]"
```

The second blank is `ANTHROPIC_GOOGLE_CLOUD_WORKSPACE_ID`, the environment variable that supplies the workspace ID. A developer who prefers to set the value in code can pass `workspace_id` to the constructor instead:

```python
from anthropic import AnthropicGoogleCloud

client = AnthropicGoogleCloud(workspace_id="your-workspace-id")
```

The class itself is included in the base `anthropic` package, and the extra adds the dependencies it needs. The Google managed offering is separate and uses `AnthropicVertex`.